**Q: This is my first time looking at single-cell RNA-seq QC plots. What should I notice in the histograms and violin plots?**

The scverse QC guidelines in the single-cell-rna-qc skill of Anthropic's bio-research plugin list three histogram shapes. Bimodal distributions may indicate mixed cell types or quality issues. Long tails are common for count depth (total counts per cell), and filtering by Median Absolute Deviation (MAD) handles them. Sharp cutoffs may indicate prior filtering or technical artifacts. Violin plots show the shape and density of a distribution. In them the median appears as a line and the mean as a diamond, and the two should be similar when the distribution is symmetric. Wide distributions suggest high heterogeneity.